**Conventional wisdom on my team: a smaller model working hard beats a big model at minimum effort on price. Does that hold with Claude Fable 5.1?**

Test it before assuming so. At `low` effort, Claude Fable 5.1 is often competitive with Claude Opus and Claude Sonnet models on cost per task while scoring higher. Wherever you would otherwise run a smaller model at a higher effort level, put Claude Fable 5.1 at `low` into the comparison on your evals.

One caveat applies to lookup-heavy work. At `low`, Claude Fable 5.1 calls search and retrieval tools less often and may answer from memory instead. If your task depends on those tools, check in your evals whether the model actually searches.